**Claude Fable and Claude Mythos reasoning on Claude Opus 5.6**

Claude Fable and Claude Mythos models pass their reasoning to Claude Opus 5.6 in only two cases: Claude Fable 5.2 and Claude Mythos 5.2. Other models in those two families don't. The rule is broader for the Opus, Sonnet and Haiku classes. When a Messages API conversation switches to Claude Opus 5.6 from Claude Opus 5.5, Claude Sonnet 5.6, Claude Haiku 5.5 or any earlier model in those classes, the reasoning carries over.